# Security briefing: the claude-quickstarts Cloudflare Containers demo

**Subject.** A demo in anthropics/claude-quickstarts in which a Cloudflare Worker receives Anthropic's `session.status_run_started` webhook and starts one container per managed-agent session.

**Public endpoint.** The Worker (`src/index.ts`) accepts only POST, limits the body to 1 MiB, and checks the signature before it polls and acks the work queue, up to 25 items. Work items with the wrong environment or a malformed ID are skipped.

**Secrets and settings.** Deployment stores two secrets with `npx wrangler secret put`: `ANTHROPIC_ENVIRONMENT_KEY` and `ANTHROPIC_WEBHOOK_SECRET`. The second holds a placeholder at first. After `npx wrangler deploy` prints the URL, you register it in the Console (Manage -> Webhooks), in the same workspace as the environment, and replace the placeholder with the `whsec_...` secret issued there. The `env_...` ID goes in `wrangler.toml` as `ANTHROPIC_ENVIRONMENT_ID`.

**Container image.** The base is `debian:12-slim`, with `ant` pinned by `ARG ANT_VERSION`, plus `rg`, `git`, `curl` and `jq`. It runs as a non-root `sandbox` user. The setting `ssh = { enabled = true }` in `wrangler.toml` permits `wrangler containers ssh` into a runner for debugging, and the README says to turn it off for anything real.

**Main exposure.** `ant beta:worker run` lacks a per-session credential, so every container receives the environment key. An agent running arbitrary bash can read it, and whoever holds it can claim any session's work in that environment. Isolation here shields Cloudflare's hosts and leaves sessions unshielded from each other, which restricts the variant to environments whose sessions all trust one another.

**Cost exposure.** The environment is the unit of trust. A person who can create a session in the workspace with that `environment_id` gets a container billed to the deployer's Cloudflare account.